**`--fallback-model` and auto mode in Claude Code 2.1.152**

`--fallback-model` is the Claude Code flag that configures a model to fall back on. Starting with version 2.1.152, when the primary model is not found, Claude Code switches to the configured fallback for the rest of the session instead of failing every request. Version 2.1.152 also changed auto mode, which no longer required opt-in consent.